**Turning on HD video only where 720p is supported**

An app that wants HD video in the Zoom Video SDK for Web should first confirm that 720p is available, and pass `{ hd: true }` to `stream.startVideo()` only if it is. That check-then-enable order is a best practice listed in the video-sdk/web skill of the Zoom plugin (Anthropic's knowledge-work-plugins repository). The method that answers the 720p question is `stream.isSupportHDVideo()`.

```javascript
if (stream.isSupportHDVideo()) {
  await stream.startVideo({ hd: true });
}
```